The **Desktop usage** page shows usage analytics for a Claude Desktop third-party (Desktop 3P) deployment. There are two ways to reach it: go to **Organization settings > Desktop 3P > Desktop usage**, or click **Analytics** in the user menu on claude.ai. Members with the Primary Owner, Owner, or Admin role can open it. So can members whose role from the **Admin roles** page includes the **Analytics** permission.